**Q: Our corporate proxy has a rule for exactly `/v1/messages`, because I thought that all Claude Code model requests use that one path. Now I see requests to longer paths. Why?**

An exact match is too narrow. Claude Code 2.1.352 (December 17, 2026) changed Pro, Max and Ultra sessions that have custom certificate or TLS settings, so that some model requests use paths under `/v1/messages/`.

The release also announced a wider rollout: on January 5, 2027 or later, all paid subscriptions behind a proxy or a custom certificate authority (CA) would send some requests to paths under `/v1/messages/`.

In both cases the fix is the same. Proxy rules should match the `/v1/messages` prefix, which covers the longer paths beneath it.